A developer at a library consortium is narrowing which tools can supply links for his Claude API application to open. He knows he wants only his catalog search tool to count, but he is unsure how to write that tool into the list.

Web fetch tool filters in the Claude API beta Messages reference carry a `tools` list, and each entry is a `BetaWebFetchURLSourceToolReference`. It has two fields: `type`, fixed to `"tool_reference"`, and `name`, a string. For his catalog tool the entry looks like this:

```json
{"type": "tool_reference", "name": "catalog_search"}
```

The name cannot be arbitrary. It must match a tool declared in the same request's `tools[]`, so he checks that `catalog_search` appears there in every request that uses this filter entry.